**What is Productboard, and what does its Claude connector actually do?**

Productboard is a product management platform. Teams use it to capture customer feedback, plan features and initiatives, and write specs. The Productboard connector, listed in the Claude marketplace, lets Claude work directly with that data, so the feedback, plans and specs a team keeps in Productboard become material Claude can use in a conversation. Two conditions apply. A workspace admin in Productboard has to turn on MCP access before anyone can use the connector, and once it is connected Claude sees only what the user can see in Productboard.